Ravi, a solo founder, opens Claude Code each morning and spends his first message pasting in which files changed and what remains on his to-do list.

A SessionStart hook removes that step. It fires when Claude Code starts a new session or resumes an existing one, and whatever its script outputs is added to the conversation context, so Claude begins with that information already loaded. Anthropic's December 11, 2025 hooks article names injecting git status, loading TODO lists and setting environment context as common uses, and shows this configuration:

```json
{
  "hooks": {
    "SessionStart": [
      {
        "hooks": [
          {
            "type": "command",
            "command": "git status --short && echo '---' && cat TODO.md"
          }
        ]
      }
    ]
  }
}
```

The command's stdout becomes context, which gives Ravi's sessions his current git status and TODO list from the start.